Stopping an agent and walking away from it are separate actions when a terminal is attached to a Claude Managed Agents session through `ant beta:sessions connect` in Anthropic's `ant` CLI. Walking away leaves the session running, and the whole transcript comes back on the next connection; the key is Ctrl+C, or Ctrl+D if nothing has been typed. Halting the running agent means sending a `user.interrupt` event, which is bound to Esc.